**Very young tokens and repeated resends get no new pair**

Not every quick resend of a replaced refresh token is rewarded with new tokens. Imagine a Linked billing app (Claude Platform OAuth, beta) that refreshes a customer twice in rapid succession, so the token it sent second was less than 30 seconds old at replacement. Resending that token within 30 seconds fails even on the first attempt. Any resend after the first, inside the same 30 seconds, fails as well. The customer's connection to your user profile stays in place in both situations, and the error that `auth.claude.com` returns is `invalid_grant`.